**Q: Where do the SSO settings live for Claude? And do I set them separately for each org we've joined together?**

Look in the Authentication section, which holds the settings for configuring single sign-on (SSO). It is where you set up the primary SSO connection and the policies that apply across multiple joined Claude or Claude Console organizations. Joined organizations are those linked to the same parent organization, the entity that stores SSO settings for sharing. Because the connection and policies there reach across the joined organizations, they share that configuration. Domain verification has to be completed before SSO can be configured.